`role_type` 1 in a Zoom Video SDK JWT gives a different status depending on join order: the first user to join with it becomes host, and subsequent joiners with it become co-hosts. `role_type` 0 does not depend on order, since those users are participants whether they join first or later. This mapping appears in the authorization reference of the partner-built Zoom plugin for Claude.